**`listTools`, `createTarget`, and `secondCall`**

`listTools`, `createTarget`, and `secondCall` are functions that Anthropic's TypeScript sample for receiving Claude file uploads uses but doesn't define. The developer defines them above the sample code. The Python sample expects the names `list_tools`, `create_target`, and `second_call`. `createTarget` returns a signed URL and `requestState`, the string with which the MCP server matches an upload's second call to the request that it issued. The samples implement the experimental extension `io.modelcontextprotocol/files`. In TypeScript, the three names are used like this:

```ts
server.setRequestHandler("tools/list", listTools);

const { url, requestState } = await createTarget(params, ctx);

await secondCall(request.params, declared, ctx, state);
```